**Q: Honestly, I'm skeptical. Asking a language model to carry a random-looking string through a long chat sounds fragile, especially once the history gets summarized. How does the MCP proposal defend that?**

SEP-2567 (created 2026-03-11), which replaces Model Context Protocol sessions with explicit IDs, argues that carrying opaque identifiers is already routine. It lists file paths, URLs, commit hashes, PR numbers and UUIDs returned from prior tool calls, and asserts in general terms that the models current at its writing carry them reliably. The proposal treats compaction, where a conversation is summarized and part of it is dropped, as the harder case. Its point is that compaction affects any long-horizon state. If the compactor drops live tool-call results, the model loses track of what is in a session-scoped cart as well, not only the cart's ID.